After a repository was renamed, Gustav, a release manager, suspects that the conditions deciding whether his pipeline's identity is let in no longer fit. He wants to read those conditions instead of guessing.

They live in the `match` object of the pipeline's federation rule, the Claude API authorization rule that binds an external OIDC identity to Anthropic, evaluates its match conditions and mints an OAuth access token. The Get Federation Rule endpoint, `GET /v1/organizations/federation_rules/{federation_rule_id}`, returns that object with four fields: `audience`, `claims`, `condition` and `subject_prefix`. The `claims` field is a map of string values. With placeholder values, the shape is:

```json
{
  "match": {
    "audience": "audience",
    "claims": {
      "foo": "string"
    },
    "condition": "condition",
    "subject_prefix": "subject_prefix"
  }
}
```

Gustav authenticates with an `org:admin` OAuth access token, since the endpoint does not accept Admin API keys.